The GitHub repository anthropics/k12-teacher-skills, titled "Agent Skills for K-12 Teachers", contains two things: the source code for a set of agent skills and the framework used to evaluate them. These are the agent skills that come included with Claude for Teachers. The repository is therefore the place to read how those teacher-facing skills are written and how they are evaluated.